An indie app developer keeps several side folders checked out from one repository. Before automating cleanup of branches that were deleted on the remote, she worries that a script might try to remove the folder she is standing in.

The `clean_gone` command in the commit-commands plugin from anthropics/claude-plugins-official guards against that. For each branch marked [gone] (deleted remotely, still local), its script runs:

```bash
worktree=$(git worktree list | grep "\\[$branch\\]" | awk '{print $1}')
if [ ! -z "$worktree" ] && [ "$worktree" != "$(git rev-parse --show-toplevel)" ]; then
  echo "  Removing worktree: $worktree"
  git worktree remove --force "$worktree"
fi
```

The first line looks up the path of the branch's worktree. Removal happens only when two conditions hold: a path was found, and it differs from the current repository's top level reported by `git rev-parse --show-toplevel`. When both hold, the worktree is removed with `--force`.